Before a farm-management startup merges a branch that automates its replies to cases from Anthropic, the reviewer leaves two comments on the pull request: how mature is this feature, and which agreement does it fall under?

The branch uses the Safety Cases API, which lists, reads, and responds to Safety Cases, the cases that Anthropic sends to a customer's team. That API is documented as part of Enterprise Frontier Safeguards on Claude Platform.

For the first comment, the developer can write that Enterprise Frontier Safeguards is in beta. For the second, it is available under the startup's agreement with Anthropic. Examples of such an agreement are the Internal use only terms, the Commercial Terms of Service (https://www.anthropic.com/legal/commercial-terms), and the Service Specific Terms (https://www.anthropic.com/legal/service-specific-terms).